Last month Kwame, who maintains an open-source library, read every script in a Claude Code add-on before installing it. Today he opens one of those scripts again and finds lines he has never seen.

Plugin auto-update can produce this. When auto-update is on for the marketplace (the catalog Claude Code fetches plugins from) that a plugin was installed from, Claude Code updates that plugin in the background. The files Kwame reviewed can then change on disk, so his earlier review describes an older copy.

Auto-update can be turned on or off per marketplace, so Kwame can switch it off for this marketplace and leave it on for others. To check what is installed now, he runs:

```bash
claude plugin details <plugin name>
```

It prints a `Component inventory` for the installed copy under `~/.claude/plugins/cache/<marketplace>/<plugin>/<version>/`.